**Claude Tag API: availability and beta header**

The Claude Tag API gives Claude Enterprise organizations programmatic control over how Claude is set up in their Slack channels, including removing a channel's settings, sessions, and memory from Claude Tag. The API is in beta, and its beta header value is `experimental-claude-tag-2026-10-21`. Access is limited to Claude Enterprise organizations, so an organization on any other plan can't use it.